A game publisher's shared model proxy inserts caching markers into every request that crosses it. After a player-support agent on a self-hosted Claude Managed Agents server starts calling through this proxy, some turns fail.

The markers are `cache_control` breakpoints, and a model gateway (a proxy that the team runs for model calls) has a limit on how many it may add to the server's requests. The limit depends on the server's `inference.provider` setting:

* With the default provider, `anthropic`, where `ANTHROPIC_BASE_URL` points at the gateway, the gateway adds no `cache_control` breakpoints.
* With the `gateway` provider, it adds at most one.

If the gateway adds more, some turns can fail. The developer checks which provider the server uses, then has the proxy's insertion rule turned off or capped at one breakpoint for this traffic.